The silent first minute, when a Slack user couldn't tell whether Claude had heard the request, is gone, according to Anthropic. An acknowledgment now arrives in seconds, where Claude previously started up without saying anything. The speedup applies to that first reply, and the underlying work still takes the same time as before. This change came with the August 13, 2026 update to Claude Tag.